**Are external keys in the Claude API created per workspace?**

*I'm new to this and assumed each workspace owns its own external key. Is that how it works?*

The ownership sits one level higher. In the Claude API, an external key is a CMEK external key config, and it belongs to the caller's organization. Configs are organization-scoped, which shows in the path you use to update one: `/v1/organizations/external_keys/{external_key_id}`. A workspace does not own a config; it attaches to one. That attachment has a consequence: once any workspace references the config, its provider fields become effectively immutable, since existing encrypted data needs the config for decryption.